**Matching a stored connection ID against the Console**

After a code exchange, your back end holds a connection ID and you want proof that the Linked billing link (beta, Claude Platform OAuth) is real. The Claude Console offers two checks on the operator's side. An Admin can open the User profiles page and look for the **Linked** status on the customer's profile; members in other roles aren't shown it. To verify the ID itself, go to the OAuth app's **Overview** tab and find the customer under **Linked customers**.